**Code review: a usage logger that misses compaction and thinking tokens (Python, Claude API)**

The pull request adds per-request logging to a service that previously recorded nothing about tokens:

```python
def log_usage(response, logger):
    u = response.usage
    logger.info("cache_read=%s cache_write=%s",
                u.cache_read_input_tokens,
                u.cache_creation_input_tokens)
```

**Reviewer:** Adding usage logging is worth merging. For cost optimization it counts as a free win, meaning a change that leaves output quality alone. Until it ships, our spend profile has to be estimated from the request-building code. I have three comments.

First, log the whole of `response.usage` in place of two fields. We want the cache hit rate, the input/output split and thinking spend as measurements, and the full object gives us those at zero API cost.

```python
def log_usage(response, logger):
    logger.info("usage=%s", response.usage)
```

Second, the analysis job should look for `usage.output_tokens_details.thinking_tokens`. Where a response carries that field, it is a direct meter of thinking spend. The job should handle responses that lack it.

Third, this service uses compaction, which is a step run on the server. When a request runs a server-side step like that, the step's tokens are itemized under `usage.iterations`. The job needs to add up the iterations. A report built on the top-level counts alone is the wrong basis for those requests.

Once this is deployed, pull a representative day of log lines and use that as the sample for the cost profile.